To replace a vague task like "investigate API failures" with a specific one like "check rate limiting in auth service," a developer can hand cryptic error logs to Claude and request "probable root causes ranked by likelihood." Anthropic says Claude then points to the responsible service, configuration change or code path. The advice is part of the Claude.ai guidance in "Fix software bugs faster with Claude," an October 2025 article that identifies Claude Sonnet 4.5 as the model analyzing errors there.